The `task_notification` message of the Claude Agent SDK for TypeScript was extended in two releases. Version 0.3.331 changed its `output_file` field to name a foreground subagent's output file, as it already did for background subagents. Version 0.3.334 added `duration_ms` for shell commands, which says how long the command ran.